Concert season pushed up the Claude API costs of a ticketing site's support bot, and the first idea in the team chat is to swap in a smaller model. The bot has no eval, meaning no test set that scores its answers.

Model selection belongs at the end of cost optimization. The choice of model constrains the intelligence ceiling, so it follows every lever that does not. Free wins such as prompt caching, input and output token hygiene and batch processing go first, then budgets and effort.

One exception exists. A project with an eval that runs a hillclimb loop (one change at a time, kept or reverted against the eval) can explore model and effort combinations early, since the eval can detect a stronger model at lower effort being cheaper. Without an eval that case is invisible, and a model swap is the riskiest change this team could make.